# Support reference: why accounts differ in access to unified Claude

The unified Claude experience combines chat and Claude Cowork in one conversation. A plan name alone doesn't settle whether a given person has it, since even accounts on the same plan can differ. These are the situations a support person is likely to meet.

**An individual on Pro, Max, or Ultra.** No setting exists for this person to enable. When the account moves, its chats, tasks, projects, and settings move too. Warn them that the change is one-way on these plans: separate **Chat** and **Cowork** options can't be restored afterward.

**A member of an Enterprise organization.** The plan has the unified experience where **Chat and Cowork unified** is turned on, as on Team plans. On Enterprise, the member's role can also affect access.

**An organization that uses zero data retention (ZDR).** Enabling the unified experience isn't possible for this organization.

**An organization with customer-managed encryption keys (CMEK).** Here the default depends on the date:

| Period | State of the unified experience |
|---|---|
| Before February 1, 2027 | Off until an Owner or Primary Owner turns it on |
| On February 1, 2027 | Turns on by default, unless an Owner or Primary Owner selected **Keep disabled** beforehand |

**Keep disabled** is found in **Organization settings > Capabilities**. One exception limits the table: a CMEK organization that also uses a HIPAA-ready configuration or ZDR isn't subject to the February 1, 2027 date.